**We send our Telegram subscribers a weekly roundup of links. My understanding is that Telegram Posts Skills - Automations.app has a skill that covers exactly this. Correct?**

That's right. The skill is telegram-editorial-link-digest, and a weekly roundup is one of the formats it creates. It also produces Telegram channel digests, resource bundles and news posts. As the plugin's listing on the Claude marketplace describes it, the output comes with accurate summaries, dates, clear sources and verified links. For your roundup, that means readers should get summaries that match the material, dates, a clear view of where items come from, and links that have been checked.